Halfway through a key-creation guide, a cloud engineer at a shipping-pallet manufacturer reaches a heading that reads "In Claude" and writes to the quoting-software vendor asking what to do there.

That part isn't the manufacturer's job. When a customer creates its own key for a vendor that uses Enterprise Frontier Safeguards (EFS), in beta on Claude Platform, the customer follows Anthropic's customer-managed encryption key (CMEK) guide for AWS KMS, Google Cloud KMS or Azure Key Vault, but skips the parts headed "In Claude" and anything about the Claude Console. The vendor handles those.

Support follows the same path. Wherever the guide says to contact Anthropic, the manufacturer contacts the vendor instead. The manufacturer creates the key in its cloud account and sends back the details.